The `numbering` option on a `Paragraph` in the `docx` JavaScript library turns that paragraph into a list item. It points to an entry in the Document's numbering config by its `reference` name and picks a `level`. The `docx-js.md` tutorial in the resume-generator demo of anthropics/claude-agent-sdk-demos writes a bullet item this way:

```javascript
new Paragraph({ numbering: { reference: "bullet-list", level: 0 },
  children: [new TextRun("First bullet point")] })
```

Paragraphs placed inside a `TableCell` accept the same option, which produces bullet points within a table.